**My team is on the business side, and most of what we ask about our data is routine. I assumed Spotter by ThoughtSpot was really meant for data specialists doing big strategic work. Is that right?**

That reading is too narrow. The Claude marketplace listing for the ThoughtSpot Spotter plugin addresses both business teams and data teams, and it describes a range that runs "from everyday data questions to high-level strategic analyses." Routine questions from a business team therefore fall within the stated scope. According to the listing, Spotter helps these teams get answers and insights that they can "trust, validate, and act on," and the aim it gives is "enabling everyone to use data to drive the business forward." These statements are the listing's own description of the plugin.